**Common mistake in the Zoom plugin's state-parameter page: predictable state**

The OAuth state-parameter page of the Zoom plugin, a partner-built Claude plugin in anthropics/knowledge-work-plugins, lists "Using Predictable State" among its common mistakes. `state` is the parameter that protects an OAuth flow from Cross-Site Request Forgery (CSRF). The page marks `Date.now().toString()` as wrong because an attacker can predict it, and it gives a cryptographically random value as the correct choice.

```javascript
// Wrong: predictable state
const state = Date.now().toString(); // Attacker can predict!

// Correct: cryptographically random state
const state = crypto.randomBytes(16).toString('hex');
```